Inkbox, a Claude marketplace plugin that gives an AI assistant its own email address and phone number, also provides a contact book and notes. Its listing states that the assistant maintains both, and that they "carry context between conversations." Information the assistant keeps in them during one conversation therefore remains available in a later one.